For a chess-coaching app on Claude Fable 5.2, a developer has started hand-writing a script that sends a conversation, tampers with it and looks for a complaint. A ready-made command does this job.

Preserved thinking ties each `thinking` block's `signature` to the conversation before it, and the API checks the match when the transcript returns. The Python probe's self-test proves that this check is wired for a given model:

```text
python3 shared/preserved-thinking-migration/drop_block_probe.py --self-test --model <the target model id> --yes
```

The run makes three short requests. One mints a thinking block, and two replay it. All three are billed at the model's normal rates, so the cost should be stated and approved before running. The probe uses the `thinking-binding-controls-2026-08-01` beta, and it should be run with a test key, never against production traffic.